Kenji is building an internal admin form where teammates paste a new GitHub credential for an agent's repository. He wants to know which fields the form must collect and what checks to run before submitting.

The form should post to the Claude API's Update Session Resource endpoint, part of the Managed Agents beta (`POST /v1/sessions/{session_id}/resources/{resource_id}`). Its body has exactly one parameter, `authorization_token`, and it is required. The value is a string holding the resource's new authorization token, with a minimum length of 1 and a maximum length of 4096 characters.

So Kenji's validation should reject an empty field and anything longer than 4096 characters. No body fields exist for changing other properties of the resource. He should also offer the form only for `github_repository` resources, since those are currently the only type that supports token rotation.